**`created_at` and `archived_at` in `anthropic_beta_tunnels`**

`created_at` and `archived_at` are the two time attributes on each tunnel listed by the `anthropic_beta_tunnels` data source in the Anthropic Terraform provider (`anthropics/anthropic`, public beta). Both are read-only Strings in the RFC 3339 datetime format. `created_at` indicates when the tunnel was created. `archived_at` indicates when it was archived, and it is null if the tunnel is not archived.

```hcl
data "anthropic_beta_tunnels" "all" {}

output "created" {
  value = { for t in data.anthropic_beta_tunnels.all.items : t.id => t.created_at }
}
```